The Raw Video Capture example for the Zoom Video SDK on Windows, part of the partner-built Zoom plugin in the anthropics/knowledge-work-plugins repository, reduces raw frame capture to three steps. First, subscribe to a user's raw data pipe with a resolution and a delegate. Second, receive each YUV420 frame in the delegate's `onRawDataFrameReceived()` callback. Third, either write the frame's Y, U and V buffers to a file or convert them to RGB.

```cpp
IZoomVideoSDKRawDataPipe* pipe = user->GetVideoPipe();
pipe->subscribe(ZoomVideoSDKResolution_720P, capture);
// frames arrive in capture's onRawDataFrameReceived(YUVRawDataI420* data)
```